When a user turns a plugin on or off for their own account, the activity feed of Anthropic's Compliance API (`GET /v1/compliance/activities`) records it. The record can give the plugin's identifier in `plugin_id`, its name in `plugin_name`, and the marketplace it was installed from in `marketplace_id`, but any of these may be absent or null. Switching a plugin on produces `claude_plugin_enabled`, while switching it off produces `claude_plugin_disabled`.